One effort level need not cover an entire Claude Fable 5.2 workflow. Effort sets thinking, tool calls, turn time, and token use, and levels can be mixed: `medium` while you plan and iterate with the model, for example, then something higher for the long, unattended part. Per-message effort (beta, `mid-conversation-output-config-2026-07-01` header) makes the switch inside a conversation where it is available. The new level stays in force until another change replaces it.